`build-connector` is the skill that Claude offers, within Anthropic's Small Business plugin, when an owner wants an unconnected or unlisted tool in a workflow. As the canva-creator skill describes it, `build-connector` looks in the connector directory first. If that doesn't supply the tool, it connects through Zapier. It never hand-builds an integration against a raw API.